A platform engineer at a logistics firm, Mei, has been asked to list a colleague's formatter plugin for Claude Code users. The plugin lives as a package on an internal npm registry, and she needs to know exactly how the entry is nested.

In a Claude Code marketplace's `marketplace.json`, the entry has a `name` and a `source` object, and that object has its own `source` key set to `"npm"`:

```json
{
  "name": "formatter",
  "source": {
    "source": "npm",
    "package": "@<SCOPE>/<NAME>",
    "version": "^2.0.0",
    "registry": "https://npm.example.com"
  }
}
```

Mei replaces `@<SCOPE>/<NAME>` with the real package name. The `version` value here is a semver range; omitting it fetches `latest`. The `registry` field is for packages that aren't on the default registry, and its URL must use `https` unless it is the installing user's own default npm registry.